Editing the allowed hostnames in the settings file of a self-hosted Claude Managed Agents server isn't always enough, for instance when adding `mcp.example.com:443` for beta workload authorization grants. An environment variable takes precedence over the file's list, and an empty value still counts as set. Check for `CMA_MCP__ALLOWED_HOSTNAMES` and, if it is present, update it along with the file.